Kenji looks after the computers of a university lab where people use Macs, Windows PCs and Linux workstations. When someone's local tool won't connect to Claude Desktop, he has been asking for screenshots, which rarely explain anything.

Claude Desktop writes log files about Model Context Protocol (MCP) activity. MCP servers are the programs that give Claude extra tools, such as file access, and the logs are where to look for why one is not connecting. The folder depends on the operating system:

- macOS: `~/Library/Logs/Claude`
- Windows: `%APPDATA%\Claude\logs`
- Linux: `~/.config/Claude/logs`

Kenji now asks each person to open the folder for their platform. Inside, `mcp.log` holds general logging on connections and connection failures, while files named `mcp-server-SERVERNAME.log` hold the stderr output of individual servers.